**Q: What are my options for submitting to the Claude directory? I run an MCP server and also have a few skills written.**

The Claude directory submission portal, which Anthropic announced on September 25, 2026, offers two paths.

1. **Single MCP connector.** You point the portal to your remote MCP server.
2. **Plugin bundle.** You combine MCP servers and skills, host them on GitHub, and submit the repo.

If you want to submit only the server, and it is a remote one, the first path fits. To ship the server and your skills together, use the plugin bundle. Anthropic says the portal guides you from submission to launch whichever path you choose.